An in-meeting panel, the main client, webinar contexts, immersive or camera mode through the Layers API, and shared state through collaborate mode have one thing in common: each involves a web app running inside the Zoom client. For a developer who wants that kind of app, the `zoom-apps-sdk` skill in the partner-built Zoom plugin for Claude, published in Anthropic's knowledge-work-plugins GitHub repository, points to Zoom Apps (the Apps SDK).